A systems administrator at a university is looking through a lecturer's Windows PC and finds several folders with long GUID names where the Claude Office add-in keeps its data. She needs to know which belongs to the lecturer's staff login and which to a personal login.

On Windows, the add-in's storage path includes the signed-in Office account:

```
%LOCALAPPDATA%\Microsoft\Office\16.0\Wef\webview2\<account>\2\[n]\EBWebView\
```

The `<account>` part is the GUID, and its ending tells the account type. A GUID ending in `_ADAL` is a work or school account. A GUID ending in `_LiveId` is a personal Microsoft account. Because the account is part of the path, each account reads its own folder. The export guide in the claude-for-msft-365-install plugin documents this layout.